Claude Code on the web runs sessions in the cloud, and that cloud is Anthropic-managed by default. A session continues after you disconnect. This makes the web surface the best fit for two kinds of work: long-running tasks that don't need much steering, and work that should carry on while you're offline. Web sessions are reached from a browser at claude.ai/code.